**The bucket survives but a role gets deleted: does EFS storage still work?**

*We've protected the S3 bucket from deletion, so I figure we're covered. The roles and key are just plumbing, aren't they?*

Protecting the bucket alone leaves a gap. Customer-owned storage in Enterprise Frontier Safeguards (EFS, beta) keeps a workspace's Sealed Safety Data in your own bucket, and it depends on the bucket, its encryption key, and the roles that give Anthropic access. If something deletes any one of them, your bucket stops working.

So a prerequisite is that no automation in the cloud account deletes the bucket, key, or roles. Ask the team that manages the account what runs there, since some test accounts have a cleanup job.